`waypoints/02_protocol_foundation.md` is the main output of the Protocol Foundation subskill, Step 2 of the clinical-trial-protocol skill in Anthropic's anthropics/healthcare GitHub repository. The subskill's instructions, in `02-protocol-foundation.md`, tell Claude to create it as a new markdown file. Its content begins with the protocol title page, followed by Sections 1-6 of the clinical study protocol. The expected size is about 100KB and about 1,500 lines. It is one of the skill's waypoints, the files in which each step saves its work for later steps.